**Who decides what reaches the conversation?**

Priya maintains internal software for a logistics firm and is connecting her shipment system to Claude. She wants three things: Claude looking up a parcel when it needs to, the application attaching the routing manual, and dispatchers launching a standard report from a menu. She wonders whether these are one mechanism or several.

The Model Context Protocol (MCP) defines three server-side primitives, and they differ in who controls them. Tools are model-controlled: Claude decides when to call them. Resources are application-controlled: the host application decides what to pull into context. Prompts are user-controlled: they are surfaced as slash commands or menu items.

For Priya's server, the parcel lookup is a tool, the routing manual is a resource, and the dispatcher's report is a prompt. Anthropic's `build-mcp-server` skill draws this three-way distinction in its `resources-and-prompts.md` reference.